**Is there a quick way to try out a hookify pattern before blaming the rule itself?**

A one-line Python command does it. Patterns in the hookify plugin use Python regex syntax, and the `/hookify` command file gives this test for the command line:

```bash
python3 -c "import re; print(re.search(r'pattern', 'test text'))"
```

Replace `pattern` with the rule's regular expression and `test text` with a string that should trigger it. To check the pattern `rm\s+-rf` against a sample command, run:

```bash
python3 -c "import re; print(re.search(r'rm\s+-rf', 'rm -rf /tmp/test'))"
```

The command file lists this test among its steps for a rule that doesn't trigger after creation.